**Is there a switch to turn on session threads in Claude Managed Agents, and can I use them outside the Claude API?**

There's no separate switch. Session threads, the per-agent threads of a multiagent session, are always on in Managed Agents. They are in beta on every model, and requests require the beta header `managed-agents-2026-04-01`. You aren't limited to Anthropic's direct API either. Session threads are available in beta on four platforms: the Claude API, Amazon Bedrock, Claude Platform on AWS, and Claude Models on Google Cloud (Anthropic managed). The status is beta on all four, and picking a different supported model doesn't change it.